For MCP server tool configuration in a request, the Claude API's beta Messages API defines an object made of an `allowed_tools` field and an `enabled` field. The first holds an array of strings and the second holds a boolean. Neither is required, and each also accepts null. The object that holds this pair of fields is named `BetaRequestMCPServerToolConfiguration`.